**Credentials for reading Google Workspace groups from a Claude apps gateway**

The Google Workspace Admin SDK Directory API requires a real administrator as its subject, so a Claude apps gateway that reads users' groups from it uses a service account impersonating a Workspace admin. Two things have to be prepared. One is a service-account key file with domain-wide delegation on `https://www.googleapis.com/auth/admin.directory.group.readonly`. The other is the address of the administrator to impersonate. In `gateway.yaml`, the file's path goes in `service_account_json_path` and the address in `admin_email`, both inside the `oidc.google_groups` block.